Priya, a platform engineer, already manages her company's Anthropic organization with an Admin API key. She writes a script to list the rules that let outside workloads authenticate, plugs in that key, and wonders whether it will work.

It won't. In the Claude API's organization section, the federation rule endpoints do not accept Admin API keys. All of them demand an OAuth access token carrying the `org:admin` scope. The requirement covers the full set: creating, listing, getting, updating and archiving a rule, plus adding, listing and removing a rule's workspaces.

Priya needs to swap credentials. She can get a suitable token interactively:

```
ant auth login --scope org:admin
```

A workload identity federation (WIF) rule can also supply one. With that token, her call to `GET /v1/organizations/federation_rules` meets the authentication requirement.